Before letting a conversation run on while its summary is written, check that the model qualifies. On the Claude API, one Haiku model does, `claude-haiku-5-5`, along with four Sonnet models: `claude-sonnet-4-6`, `claude-sonnet-5`, `claude-sonnet-5-5` and `claude-sonnet-5-6`. Six Opus models qualify: `claude-opus-4-6`, `claude-opus-4-7`, `claude-opus-4-8`, `claude-opus-5`, `claude-opus-5-5` and `claude-opus-5-6`. The rest are `claude-mythos-preview`, `claude-mythos-5`, `claude-mythos-5-1`, `claude-mythos-5-2`, `claude-fable-5`, `claude-fable-5-1` and `claude-fable-5-2`. Together these 18 make up the supported set for background compaction (beta), and some cloud platforms offer only part of it.